**Sizing `task_budget` from real task lengths**

`task_budget` sets an advisory token total for a Claude agentic loop (Messages API, beta header `task-budgets-2026-03-13`, supported models such as Claude Opus 5.6). Its size should reflect the actual distribution of task lengths, not a fixed default or a guess. The procedure has four steps:

1. Run a representative sample of tasks with `task_budget` left unset.
2. Record the total tokens spent on each task.
3. Set the initial budget at the 99th percentile of those totals.
4. Check how Claude's behavior changes, then move the figure up or down.